**`Files.Upload` and `Files.List` (Anthropic Go SDK, beta)**

`client.Beta.Files.Upload` sends a file to the beta Files API with POST /v1/files. It accepts an `anthropic.BetaFileUploadParams` value after the context and returns `*anthropic.BetaFileMetadata`. Its counterpart on the same path, `client.Beta.Files.List`, issues GET /v1/files with `anthropic.BetaFileListParams` and returns a cursor page of that same metadata type. In the Anthropic Go SDK the two signatures are:

```go
client.Beta.Files.Upload(ctx context.Context, params anthropic.BetaFileUploadParams) (*anthropic.BetaFileMetadata, error)
client.Beta.Files.List(ctx context.Context, params anthropic.BetaFileListParams) (*pagination.PageCursor[anthropic.BetaFileMetadata], error)
```